`disable_parallel_tool_use` is nested: it is a field of the `tool_choice` object and has no place among the top-level parameters of a Claude API request. Setting it to `true` turns off parallel tool use, where Claude calls multiple tools in one response.

```json
{"type": "auto", "disable_parallel_tool_use": true}
```

The spelling varies by SDK language. Java and PHP use `disableParallelToolUse`, while C# and Go use `DisableParallelToolUse` with a capital first letter.